**How deep a Skill's file ID is buried**

A spreadsheet's file ID is not at the top level of the Claude Messages API response. The code execution tool executes an Agent Skill's code with its Bash sub-tool, so generated files are reported in Bash result types, three levels down. Python code descends accordingly, with `block` as one content block:

```python
if block.type == "bash_code_execution_tool_result":
    if block.content.type == "bash_code_execution_result":
        for output in block.content.content:
            print(output.file_id)
```

Current tool versions return these types. The innermost items, each carrying a `file_id`, are `bash_code_execution_output` items.